**Measure request gaps when a person sets the pace**

An unattended agent on the Claude API issues its next request within seconds, while a chat assistant has to wait until someone reads and replies. For the unattended agent, most input tokens on each turn are discounted, because the cached content lasts 5 minutes by default. For the assistant, the time between requests has to be counted before choosing a setting. The setting in question is the cache duration of prompt caching.